After a Meta Ads audit, the findings can be converted into a list of actions ranked by priority, with evidence, decision thresholds, owners and next checks included. In Facebook Ads Optimizer - Automations.app, a Claude marketplace plugin, the resulting plan is review-only, and the skill that writes it is called facebook-ads-action-plan.